**Decision guide: which pre-launch lesson of "Introduction to evals" matches your question?**

"Introduction to evals" is a Claude Academy course (academy.claude.com) about evals, meaning evaluations. Its outline has three parts: "Before launch", "After launch" and "Quiz and next steps". This guide matches common questions to titles in the first and last of those parts.

*You have not launched, and you are unsure which model to pick.* Open "When to use what model", the first of the three "Before launch" lessons.

*You have no eval yet and want a small starting point.* The title that fits is "Build a minimum viable eval", the second lesson in "Before launch".

*You are considering a model upgrade and have not yet revised your prompt.* Go to the third lesson of that part, "Iterate the prompt before you upgrade the model".

*Your product has already launched.* The course keeps that stage in a separate part, "After launch".

*You have finished the lessons and want to test yourself.* Look under "Quiz and next steps" for the "Course quiz". It is the only quiz in the course, so the three pre-launch lessons have no quiz of their own. Claude Academy lists it at 10 minutes.

*You are looking for the badge.* "Completion badge" is the item that comes after the course quiz.